**Three clusters shared one MCP tunnel connect token, and it turned up in a chat channel. Can I generate a fresh one myself and paste it everywhere?** *I'm the engineer who runs our Claude Enterprise tunnel stack, not an admin.*

No, the job is split between two people. Creating tokens belongs to an Owner (Owner or Primary Owner), who opens the tunnel's page from **Organization settings > Tunnels** in claude.ai and, after revoking the leaked token, creates replacements under **Connect tokens**. The Owner makes one token for each cluster or host that used the leaked one, so your setup needs three. They reach you through your organization's secrets manager. Your part is to deploy each token on its cluster. Expect downtime meanwhile: every cluster or host using a revoked connect token stays disconnected until it gets a new one.